A sales engineer on his company's Claude Enterprise plan is moving to a new employer next month. An owner has turned on "Allow members to export their own data", and he assumes that one download will hold all his chats, the spreadsheets he attached, and the artifacts he built.

A member's own data export on a Claude Team or Enterprise plan is narrower than that. It contains his own chats and links to the artifacts he owns. The contents of files he uploaded, such as those spreadsheets, are not part of it.

The links have a limit too: after he leaves the organization, he may not be able to open them. To keep his own copy of an artifact, he opens it while he has access and exports or downloads it, if that option is available.